**Q: Before restarting for workload authorization grants, do I audit only the hostnames I just added, or the old ones too? What am I looking for?**

Check all entries, old and new. For workload authorization grants (beta) on self-hosted Claude Managed Agents, look for three cases:

1. **An `mcp.allowed_hostnames` entry without a port.** It allows every port, so replace it by naming each port in use, as in `mcp.example.com:443`.
2. **A new private host.** If its DNS records are under your control, also list its name in `mcp.private_hostnames`. That list takes the name with no port.
3. **`CMA_MCP__ALLOWED_HOSTNAMES` being set.** The variable overrides the settings file, even when it's empty, so change it as well.